Which API shape an application speaks decides which AWS host it should call for Claude. Code written for Bedrock Converse or InvokeModel goes to Amazon Bedrock's `bedrock-runtime.{region}.amazonaws.com`. Messages API calls on the path `/anthropic/v1/messages` go to Amazon Bedrock's `bedrock-mantle.{region}.api.aws`. Calls that use the Claude API's own `/v1/{endpoint}` paths go to `aws-external-anthropic.{region}.api.aws`, which is the base URL for Claude Platform on AWS.